**Questions and answers: how safe are the clear-addin-cache scripts?**

Anthropic's claude-for-msft-365-install plugin includes `scripts/clear-addin-cache.sh` for macOS and `scripts/clear-addin-cache.ps1` for Windows, which remove a stale sideloaded (locally installed) manifest of the Claude for Office add-in.

*Can they break other add-ins?* No. They act on one `<Id>` only, using direct `rm` or registry edits. They avoid `office-addin-dev-settings`, whose removal path has caused trouble on customer calls, according to the plugin's debug command.

*Can they delete something by accident?* Both dry-run by default. With no arguments they list every registered add-in. With `--id <GUID>` on macOS or `-Id <GUID>` on Windows they perform a dry run, and removal requires `--apply` or `-Apply`. Passing the ID is preferred, while a manifest path is an optional convenience that reads the `<Id>`:

```bash
./scripts/clear-addin-cache.sh ~/path/to/manifest.xml
```

*What does "NOT cleared" mean?* The ID matched nothing and the script exited non-zero. The cause is a typo or an add-in already removed, and it is not success. Re-run with no arguments and copy the ID from the list instead of escalating to a folder-wide wipe.

*Will the user lose chat history?* Not through these scripts. Chat history, skills, MCP registrations and memory are held by the WebView under the add-in's serving origin rather than its ID. macOS keeps them in `Data/Library/WebKit/WebsiteData`, apart from the manifests in `Data/Documents/wef`, and the Windows script writes to `HKCU` only, never to disk.

*Is deleting the whole `Wef` folder equally harmless?* On Windows it is destructive. The same data lives in `%LOCALAPPDATA%\Microsoft\Office\16.0\Wef\webview2\…`, and Anthropic cannot restore it once deleted. The debug command says to run `:export-data` before anyone wipes that folder.